Replay software for a travel-insurance support bot links each tool call to whichever block comes next. On some transcripts, web searches end up attached to the wrong output.

The Claude API provides ids for this job. A call to a server tool, which the API itself runs, has an `id` starting with `srvtoolu_`, and that prefix separates it from client tool calls run by the bot's code. Its result block, `web_search_tool_result` for web search, carries that id in `tool_use_id`. Matching on this field replaces matching on position.

Ordinarily the result follows the `server_tool_use` block in the same assistant turn. The exception arises when Claude calls a client tool at the same time, such as a policy lookup. That response shows the `server_tool_use` block without a result and ends with `stop_reason: "tool_use"`, and the search runs after the client results are returned.